A freelance developer is reviewing an old project quote built on Claude 3.5 Sonnet. The client wants to see the rates he assumed, including those for storing a long prompt and reusing it later.

Those rates appear in Anthropic's announcement of prompt caching, the feature that caches frequently used context between API calls. It described Claude 3.5 Sonnet as Anthropic's most intelligent model to date at that time, with a 200K context window. Prices were given per million tokens (MTok):

- Input: $3/MTok
- Cache write (storing content): $3.75/MTok
- Cache read (reusing cached content): $0.30/MTok
- Output: $15/MTok

For this model the write price was 25% above the base input price and the read price was 10% of it. The developer can cite these as the figures from that announcement.